When an engineer at an interior-design marketplace transfers from the search team to the payments team, she stays with the company but should lose access to the search team's Claude project area. The transfer workflow has no step for that yet.

The Admin API on Claude Platform removes a member from one workspace. In the Python SDK, the user ID comes first and the workspace is a keyword argument:

```python
client = anthropic.Anthropic()

removed_member = client.organization.workspaces.members.remove(
    "user_01WxYzAbCdEfGhJkMnPqRsTu",
    workspace_id="wrkspc_01JwQvzr7rXLA5AGx3HKfFUJ",
)

print(f"user_id: {removed_member.user_id}")
```

The returned object holds the removed member's `user_id`, which the workflow can log. Admin API credentials are needed, for example an `org:admin` access token in `ANTHROPIC_AUTH_TOKEN` with `ANTHROPIC_API_KEY` unset. The workflow also has to allow for one exception: organization admins and billing members cannot be removed from workspaces while they hold those organization roles.